`egress.mode` offers a choice that should follow what your agents' commands need from the network. It lives in `cma-values.yaml`, the values file for the sandboxes chart of self-hosted Claude Managed Agents on Kubernetes. Use `closed`, the default, when commands need no network. Use `gateway` when they need only certain hosts. Use `publicInternet` when they need the whole internet, and only for agents that handle neither sensitive data nor untrusted content. Take the narrowest mode in which the commands work, since a prompt injection can make an agent send data to any address within its sandbox's reach.